One slash decides whether `my-service-account-2` can call the Claude API under a federation rule written for `my-service-account`. With Idira Secure Workload Access, a SPIFFE ID may end in a pod or container name, and a Workload Identity Federation rule covers it by putting `*` in place of that name. Since all IDs beginning with the text before the wildcard are granted access, that text must end in `/`. A correct value, `spiffe://prod.example.com/k8s-nodegroup/ns/my-namespace/sa/my-service-account/*`, goes in the rule's `subject_prefix`.